Three people at a pharmacy-inventory startup disagree about a new feature that turns supplier emails into purchase orders. One wants the smartest Claude model, one wants the quickest reply, and one wants the smallest bill.

Each of them has named one of the three things to weigh across the Claude model family: capability, speed and cost. The guide "Choosing the right model" at platform.claude.com/docs/en/about-claude/models/choosing-a-model covers that evaluation. All three count, since the most capable model can be too expensive at scale and the least expensive one can fall short on quality.

From lowest to highest cost and capability, the newest models in Anthropic's cost measurements are Claude Haiku 5.5, Claude Sonnet 5.5, Claude Opus 5.5 and Claude Fable 5.2. For high-volume work with checkable outputs, Claude Haiku 5.5 is the one to try first. Candidates are compared on cost per completed task, not per token.